A Model Context Protocol (MCP) server may have tools and resources that need to be used together to complete a particular task. A developer can package that combination ahead of time as a ready-made workflow that clients invoke by name. The MCP feature suited to this is the prompt, a reusable set of messages defined on the server.